**Q: Our backend is polyglot, and we're evaluating Claude Models on Google Cloud (Anthropic managed). Is the client tied to a single language, and should I expect everything from the Claude API to carry over?**

The Anthropic managed offering has an `AnthropicGoogleCloud` client per SDK language, so each service uses the version documented for its language. The client has its own credentials and settings, which you'll need to configure for this route.

Don't count on full parity, because some features are unsupported on this offering. The page at `https://platform.claude.com/docs/en/build-with-claude/claude-models-on-google-cloud/anthropic-managed.md` lists the unsupported features together with the client, credentials and settings. Go through that list during the evaluation and mark any feature that your services rely on.